A backend engineer at a property agency is planning how charts will appear in long chat sessions of the email agent demo from `anthropics/claude-agent-sdk-demos`. She needs to record each chart shown, fetch what it needs to draw, and clear out stale ones, and she has sketched a global map for the purpose.

In the demo's UI State and Components Specification, `ComponentManager` does this bookkeeping for component instances, each of which is one render of a component. The TypeScript methods are:

```typescript
registerInstance(instance: ComponentInstance): void;
getComponentData(instanceId: string): Promise<ComponentData>;
handleLifecycleEvent(event: LifecycleEvent): Promise<void>;
pruneOldInstances(): void;
```

`registerInstance` registers an instance in chat. `getComponentData` takes the instance ID and returns its state plus config. `handleLifecycleEvent` handles component lifecycle events, and `pruneOldInstances` prunes old instances, which covers the cleanup she had planned to write herself.